**Can I rely on seeing the cost before the "paused" status?**

*Chatty question, sorry! Our bot posts a note when a Claude Managed Agents session stops at its budget, and I'd love the note to include what was spent. Could the usage numbers show up late, after the pause event?*

They come first, every time. When a session pauses at its budget, the `session.usage` event always immediately precedes the `session.status_idle` event that carries `stop_reason: budget_reached`. That usage event is a snapshot of the session's cumulative usage and tracked list cost, including a `list_cost` of the form `{amount, currency}`.

Have your handler hold on to the latest `session.usage`, then post the note when the idle event arrives. Read the session's stream for this, since child threads' own streams do not carry `session.usage`.